**Four Claude Code interface keys**

`prefersReducedMotion` reduces or turns off spinner, shimmer and flash animations in Claude Code. `promptSuggestionEnabled` can hide the grayed-out prompt suggestions in the input box. `respectGitignore` keeps gitignored files out of the `@` file picker. `respondToBashCommands` can stop Claude from responding after a `!` shell command runs. All four are interface and terminal settings, and each one works in any settings file: user, project, local or managed.